# Code review: a plugin check script under Claude Code 2.1.346

A teammate submits this script for a Claude Code plugin that works with an MCP server. The comments measure it against Claude Code 2.1.346 (December 11, 2026).

```bash
set -e
claude plugin validate            # --strict dropped: fails on bin/
TOKEN=$(claude mcp get "$SERVER" | grep Authorization)
claude -p "$SKILL_PROMPT"
```

**Line 2: restore `--strict`.** The comment is out of date. Version 2.1.346 changed `claude plugin validate` to report files in a plugin's `bin/` folder as a note instead of a warning, so strict mode no longer fails on them.

**Line 3: this no longer yields a token.** `claude mcp get` was changed to hide secret header and environment values, and `Authorization` tokens are among them. The script gets `[REDACTED]` in place of the value. Supply the token some other way.

**Line 4: the script can now stop here.** When a skill or custom command can't build its prompt, such as when its shell command fails, `claude -p` with text or JSON output exits with status 1. It used to exit with 0. With `set -e`, that failure ends the run, which suits a check script.

**A related point for the MCP server.** If a background MCP tool returns more than 50,000 characters, 2.1.346 saves the result to a file so that it uses less context. A tool that needs a higher limit can raise it with `anthropic/maxResultSizeChars`.